Never-dos are the words and structures absent from every sample of a business owner's writing, and `voice-profile.md` in Anthropic's Small Business plugin says that they matter most among the traits a voice profile captures. Its reasoning is that if an owner has never once written "circle back," "reach out to see if," or "hope this finds you well," those phrases are instant tells that someone else wrote the message.